A 400 error on a tool use request to Claude Opus 5.5, Claude Sonnet 5.5 or Claude Fable 5.1 can come from an attempt to force a tool call. Those three models refuse requests in which the `tool_choice` parameter, which controls how Claude calls tools, has the type `tool` (one specific tool is required) or `any` (some tool is required). The same forced settings go through on Claude Haiku 5.5 (`claude-haiku-5-5`). The settings in question, `{"type": "tool"}` and `{"type": "any"}`, are together called forced `tool_choice`.